**Q: How does the Tres wallet upload skill recover when the API call errors out? And is a bad exchange API key handled the same way?**

The two situations have separate instructions in tres-wallets-upload, a skill in the TRES Finance plugin for Claude Code. If the TRES MCP mutation, the call that creates the wallets in Tres Finance, returns an error, Claude is told to show the error per wallet and offer a retry. If an exchange's credentials are rejected, Claude is told to show the validation error and prompt you to re-enter the credentials. The first path offers another attempt, while the second asks you for the values again.